**Keeping competitor research focused and complete**

A readable matrix and targeted research come from limiting who is studied, and coverage of shipping, pricing and customer opinion comes from stating where to look. When asking Claude Cowork for a competitive teardown, pick two or three specific products, such as Acme and Northwind, instead of requesting a view of "the market." Then spell out the places to browse: each rival's product, docs, changelog, pricing page and recent reviews.